**Q: I changed the passphrase for my MCP Inspector secrets, and now everything looks empty and the file won't update. Did I wipe it?**

The file wasn't wiped. When the passphrase changes or is lost, MCP Inspector v2 can no longer decrypt the existing encrypted secrets file. It reads the file as empty, which is why your values seem to have vanished, and it deliberately refuses to overwrite it.

There are two ways forward. If you still have the original passphrase, restore it so that the file can be decrypted again. If it is gone for good, delete the file and re-enter the values.